User-facing progress updates are the status messages a model writes to the user during a long agentic trace, meaning an extended run of steps and tool calls. Claude Sonnet 5 supplies these regularly and at higher quality. Developers who added scaffolding to force interim messages, such as the instruction "After every 3 tool calls, summarize progress", should try taking it out when they run Claude Sonnet 5.